Every night a solar panel monitoring firm queues dozens of one-shot report jobs. Its developer notices that the process running them sits quietly for a full minute after each report before it picks up the next.

That minute is the default idle limit of the `ant` CLI worker for self-hosted Claude Managed Agents (beta). The `--max-idle` flag sets how long the worker waits while a session is idle. When the time is up, `ant beta:worker poll` moves on to the next work item, and `ant beta:worker run` exits. The default is `60s`, so a shorter value trims the wait:

```bash
ant beta:worker poll --max-idle 10s
```

A value of `0` turns the timeout off. Idle time with a `requires_action` stop reason does not count toward the limit. If `poll` uses an `--on-work` script, it ignores this flag, which then belongs on the `ant beta:worker run` command that the script starts.